`team_chat:update:shared_space_channels` is the granular OAuth scope for the Zoom Team Chat endpoint "Move shared space channels". In the Zoom plugin's granular scopes reference (Anthropic's knowledge-work-plugins repository), it stands out as the only Shared Spaces endpoint listed without an `:admin` variant. The related endpoint for listing a shared space's channels follows the usual pattern, with both `team_chat:read:list_shared_space_channels` and `team_chat:read:list_shared_space_channels:admin` listed.